# How to upload a new version of a Plugin with the Claude Plugins API

A Claude Enterprise organization adds a version to a Plugin that it owns by sending the new version's files to the Create Plugin Version endpoint, `POST /v1/organizations/plugins/{plugin_id}/versions`.

1. **Find the Plugin's ID.** The `plugin_id` path parameter is prefixed `plugin_`, as in `plugin_01JyHfbRkZvD1gW7oTqXc3Ne`.
2. **Use the right credential.** The endpoint accepts an Admin API key that has the `write:plugins` scope.
3. **Check the manifest.** The upload must contain `.claude-plugin/plugin.json`, and the `name` in that manifest must equal the `name` of the Plugin being updated.
4. **Pick a header.** `anthropic-beta: ce-plugins-2026-09-01` is accepted but not required. A request that omits it has to send `anthropic-version`.
5. **Build the body.** It is `multipart/form-data`, the same format used to create a Plugin. Send one part per file and set each part's filename to the file's path within the Plugin. Every file part is named `files[]`; a part named plain `files` is not read.

```bash
curl https://api.anthropic.com/v1/organizations/plugins/$PLUGIN_ID/versions \
    -H 'Content-Type: multipart/form-data' \
    -H 'anthropic-version: 2026-10-21' \
    -H "Authorization: Bearer $ANTHROPIC_API_KEY" \
    -F 'files[]=@plugin.json;filename=.claude-plugin/plugin.json' \
    -F 'files[]=@SKILL.md;filename=skills/review-pr/SKILL.md'
```

In each `-F` argument, the path after `@` is the local file, and `filename=` gives the path that the file has inside the Plugin. The second part above places a local `SKILL.md` at `skills/review-pr/SKILL.md`.

As an alternative to listing files individually, send a single `.zip` or `.plugin` archive that holds them all. The archive also travels in a part named `files[]`, and the manifest must be among the files it holds.